`events.stream` comes before `events.send` when a client starts a task in a Claude Managed Agents (beta) session that has dynamic workflows. In Python, the `user.message` carrying the request text (`task`) goes out inside the `with` block, ahead of the first iteration:

```python
with client.beta.sessions.events.stream(session.id) as stream:
    client.beta.sessions.events.send(
        session.id,
        events=[{"type": "user.message", "content": [{"type": "text", "text": task}]}],
    )
    for event in stream:
        ...
```

The TypeScript equivalent awaits `stream(session.id)` and only afterward calls `send`.